**How does Claude Code telemetry reach our collector once developers use the Claude apps gateway? Does it have to pass through the gateway?**

With the `telemetry` section of `gateway.yaml`, the Claude Code CLI sends metrics, logs, and, when enabled, traces to the gateway using OpenTelemetry Protocol (OTLP) over HTTP. The gateway passes them on verbatim to each destination listed under `forward_to`:

```yaml
telemetry:
  forward_to:
    - url: https://otel-collector.internal.example.com
      metrics: true
      logs: false
      traces: false
```

Each destination receives metrics only by default and opts into the other signals separately. Logs and traces can carry full Bash commands, tool inputs, and file paths.

The relay is optional. Name your collector in a policy, and sessions export straight to it without going through the gateway.